Having installed a new tool, a freelance developer named Ravi is unsure how to phrase what he needs. Is there a special syntax for getting advice? With the Pixeltable plugin from the Claude marketplace, he can make plain-language requests to get guidance from its built-in agents, the Pipeline Architect and the Debugger. The plugin's listing gives three examples:

- "design a RAG pipeline for PDF documents"
- "debug why my computed column returns empty results"
- "set up a video search table with embedding indexes"

RAG stands for retrieval-augmented generation, and a computed column is a table column filled in automatically. The three examples cover designing, troubleshooting and setting up. Ravi's current client has a library of training videos, so the third request is the closest to his job.